**Small team here, and we'd love to avoid project sprawl. Our prototype agent has an IAM role in our one Google Cloud project. Could the vault with our billing-system key just live in a second workspace of that project?**

That second workspace won't shield it. On Claude Models on Google Cloud (Anthropic managed), the Google Cloud IAM role you granted for the prototype's Claude Managed Agents (beta) workload also applies to the project's other workspaces, including the one you'd create for the vault.

A vault is the Managed Agents store for credentials, and one holding a billing key has a different trust level from a prototype. Give it a separate Google Cloud project, and put the workload that needs that key in the same project as the vault.